**Pull request description: status board for scheduled deployments**

*What this adds.* A board showing the health of our Claude Managed Agents scheduled deployments (beta, `managed-agents-2026-04-01`), which are agents that start a session on a cron schedule. It is written with the TypeScript SDK.

*Data sources.* The board listens to webhooks instead of polling. `deployment_run.*` events tell us that a scheduled run started, succeeded or failed. `deployment.*` events cover lifecycle changes: created, updated, paused, unpaused, archived and deleted. The failure panel reads run records:

```typescript
for await (const run of client.beta.deploymentRuns.list({
  deployment_id: deployment.id,
  has_error: true,
})) {
  console.log(run.created_at, run.error?.type, run.error?.message);
}
```

*Labels.* We group `environment_archived_error`, `agent_archived_error`, `vault_not_found_error` and `vault_archived_error` as resource problems. `session_rate_limited_error` and `unknown_error` each get their own label, and any other type is shown verbatim.

*Limits reviewers should know.*

- Manual runs emit no `deployment_run.*` event. They appear only when the board lists run records.
- An empty failure panel does not prove health. If a deployment's agent is archived or deleted, no run record is written for that and no more sessions are created, so the board also displays lifecycle events.
- The rate-limit label counts rejected triggers only. Such a trigger is recorded immediately and gets no retry until the next occurrence. A session that is already running handles rate limits on its own API calls.